Kenji writes automation for a game studio, and his script runs whenever the coding assistant stops. He wants it to tell the main stop apart from a subagent's, to be given a time limit, and to know which event called it. Later he also wants something to run ahead of compaction.

These needs map to changes in Claude Code's hooks, the commands attached to Claude Code events. Version 1.0.41 made three of them. It split Stop hook triggering into Stop and SubagentStop, it enabled optional timeout configuration for each command, and it added `hook_event_name` to hook input. Kenji's script can read `hook_event_name` to learn which event triggered it, and because the timeout is optional, he sets one only on the commands that need it.

His last wish came with version 1.0.48, which added a PreCompact hook.